The Melio plugin for Claude, which connects a Melio account to Claude, provides eleven tools:

- `melio_ap_query`
- `melio_ap_show`
- `melio_bills_manage`
- `melio_bills_upload`
- `melio_delivery_methods_manage`
- `melio_knowledge_base`
- `melio_organizations`
- `melio_payments_pay`
- `melio_payments_pay_batch`
- `melio_payments_review`
- `melio_vendors_manage`

Every tool name begins with the prefix `melio_`. These are the names shown on the plugin's Claude marketplace listing at claude.com/marketplace/plugins/melio.